"It searches backward, so it should find the species handbook by itself," says the engineer of an aquarium-care app. Her Claude requests contain that unchanging handbook and then today's water readings, with the only marker placed on the readings. The handbook is still never reused.

She is thinking of the lookback in Claude prompt caching, and it does less than she expects. The lookback does not detect stable content lying behind a breakpoint, the block marked with `cache_control`. It finds only entries that earlier requests wrote at their own breakpoints. Because cache writes happen only at a breakpoint, and none of her requests ever placed one at the end of the handbook, no entry for the handbook alone exists.

Moving `cache_control` to the handbook's last block creates an entry that later requests with different readings can match.